# Choosing between Claude Tag, Cowork and Claude Code

Anthropic offers several ways to give Claude a real task. Claude Tag, Cowork and Claude Code reach the same kinds of systems through different mechanisms, so the choice turns on three questions: where the work happens, whose access it uses, and who sees it.

**Should the team see and steer the work?** Use Claude Tag, which is Claude working inside Slack channels. Its access belongs to the team: an admin sets service-account credentials for each channel, and everyone in the channel sees the work.

**Is it personal research or drafting?** Use Cowork. It runs in claude.ai chat through your personal OAuth connectors, and you are the only one who sees the work.

**Is it hands-on coding in your own checkout?** Use Claude Code. It runs in your terminal or IDE with your local credentials and filesystem, and the work is visible to you alone.

Some typical cases:

| Situation | Fit |
| :- | :- |
| A launch status summary that colleagues will add to and redirect | Claude Tag |
| Background reading and a first draft for yourself | Cowork |
| Editing the repository checked out on your laptop | Claude Code |

One case sits between the first two rows. A task in a Slack channel sometimes needs something that only your own account is connected to. Claude Tag can use your personal connectors in the channel, under two limits: it does so for your own tasks, and only after you allow it. Apart from that exception, Claude works in a channel with the team's service-account credentials.